## Upload request

An upload request is an MCP server's response to Claude's first `tools/call` of an upload, and it asks Claude to send the file. It's a result whose `resultType` is `input_required`, with a `requestState` and with upload targets in `_meta` under `io.modelcontextprotocol/files`, the experimental files extension. This example leaves out `jsonrpc` and `id`:

```json
{
  "result": {
    "resultType": "input_required",
    "requestState": "...",
    "_meta": {
      "io.modelcontextprotocol/files": {
        "uploads": [
          {
            "fileId": "file-1",
            "url": "https://upload.example.com/u/01JD3V7K2M?sig=...",
            "headers": { "Content-Type": "application/pdf" },
            "credentials": "omit"
          }
        ]
      }
    }
  }
}
```

List one target for each file that has a `size` above 0 and no `data`.